**The `init` SystemMessage**

`init` is the subtype of the SystemMessage that the Python Claude Agent SDK emits at the start of each turn, and it is the first event streamed by the server in the "Hosting your agent" cookbook. Its payload reports `cwd`, `session_id`, `tools`, `mcp_servers`, `model`, `permissionMode`, `slash_commands`, `apiKeySource`, `claude_code_version`, `output_style`, `agents`, `skills` and `plugins`. An abridged example:

```text
event: message
data: {"subtype": "init", "data": {"type": "system", "subtype": "init", "cwd": "/app", "mcp_servers": [], "model": "claude-sonnet-4-6", "permissionMode": "default", "apiKeySource": "ANTHROPIC_API_KEY", ...}, "type": "SystemMessage"}
```